**Avoiding a double order**

Buying a slow seller twice can leave a business holding years' worth of it, so units already on their way must be deducted before any new quantity is proposed. The proposed figure is also fitted to the supplier's pack size, with a statement of whether it was rounded up or down. Every suggestion carries its price in dollars, since the owner's real decision concerns money more than unit counts. Claude receives these directions from inventory-planner, one of the skills in Anthropic's Small Business plugin.